`server_tool_use` and `tool_use` blocks can sit side by side in one Claude Messages API response:

```json
{
  "stop_reason": "tool_use",
  "content": [
    {"type": "server_tool_use", "id": "srvtoolu_01HxbWnMRmbWyMfUtJKC45rA",
     "name": "web_search", "input": {"query": "example article"}},
    {"type": "tool_use", "id": "toolu_01PjgRJLbXrXEMZwDNYLnBqk",
     "name": "run_command", "input": {"command": "uname -a"}}
  ]
}
```

The first is a call to a server tool, which the API runs, and the second is a call to a client tool, which your code runs. When both belong to one group of parallel tool calls, the API returns without running the server tool, so the client tool goes first.